# How to make a Claude Code mod work in the VS Code extension

A mod is a Claude Code plugin that draws interface elements, such as panes and buttons, from a `ui.render` hook. These steps adapt a mod written for the terminal to the chat panel of the VS Code extension.

1. **Confirm the version.** Mod drawing reaches the chat panel with extension version 2.1.299 or later. Sessions that don't fetch feature flags, Amazon Bedrock sessions for example, require 2.1.304 or later.

2. **Detect the panel.** Inside the hook, `e.surface` is `vscode`.

3. **Handle both layouts.** At 800 pixels or wider, panes dock beside the conversation, `e.props.placement` is `'dock'`, and `e.viewport.isFullscreen` is `true`. Below that width, panes draw above the prompt box, `placement` is `'inline'`, and 12 rows show before the pane scrolls.

```javascript
on('ui.render', { component: 'Pane' }, async ($, e, next) => {
  if (e.requestId !== 'hello-tabs') return next(e)
  const { Text } = $.ui.resolve(e)
  const narrow = e.surface === 'vscode' && e.props.placement === 'inline'
  return Text({ children: [narrow ? 'Short view' : 'Full view'] })
})
```

4. **Stop relying on size requests.** In the terminal, the `rows` field of `$.ui.open` asks for a height above the prompt (a third of the space by default), and `columns` asks for a width beside the transcript (at most 45% of the terminal). The extension ignores both and picks the size itself.

5. **Plan for clicks.** Buttons have no hotkeys in the panel. The user clicks one, or presses Enter once it has focus. A pane's `focus: true` request is granted only when the panel has focus, Claude is idle with no question waiting, and the prompt box is empty.

6. **Expect a label.** The panel frames what the mod draws or rewrites and adds the plugin's name, as in **From the token-chart plugin** or **Edited by the token-chart plugin**.